Does every visit need a full examination? An oncology research nurse asks this while checking a visit table drafted with the clinical-trial-protocol skill from Anthropic's anthropics/healthcare repository. In the skill's Schedule of Activities (Section 1.3), the physical exam is complete at baseline and final visits and directed at interim visits. Height is taken at screening only, and performance status uses the ECOG/Karnofsky scales. For women of childbearing potential (WOCBP), the pregnancy test is serum at screening and urine at visits. Disease assessment imaging is CT/MRI/PET per RECIST, the tumor response criteria. At a mid-treatment visit, then, the table calls for a directed exam and no height measurement. The skill labels its protocols preliminary and says professional consultation is required.